**Q: Examples of symptom vs. root cause in the root-cause-capa skill?**

The reference for the root-cause-capa skill, part of the Claude for Manufacturing plugin, gives three pairs. The symptom "The operator misread the print" sits on top of two revisions being in circulation while the shop copy was uncontrolled. Beneath "The tool was worn" is a tool-change interval that was set for a different material. And "The gage read wrong" traces to a calibration that lapsed with nothing flagging it. In each pair, the symptom points to who to talk to, and the root cause points to what to change so the problem cannot happen again.